**In what order does Claude Code's auto mode decide whether an action runs?**

Auto mode is the permission mode where a classifier model reviews actions instead of you. Each action goes through a fixed order, and the first matching step wins:

1. Actions matching your allow, ask, or deny rules resolve immediately.
2. Read-only actions and file edits in your working directory are auto-approved.
3. Most other actions go to the classifier.
4. If the classifier blocks, Claude receives the reason.

The first three steps each have exceptions. For example, a write to a protected path routes to the classifier even when an allow rule matches, and step 2 doesn't auto-approve it either. At step 3, an action can skip review when a `PreToolUse` hook returns `"allow"`.